Technicians query an HVAC assistant whose system prompt contains a long service manual. After moving to requests that carry only the latest question, the developer assumes that the manual is now cached as well.

Those are two separate things on a message thread, the Messages API beta that keeps a conversation on the server briefly. Later turns send only new messages regardless, but nothing is cached unless the developer asks. One way is to add cache breakpoints by hand. The other is the optional top-level `cache_control`, which requests prompt caching on each turn, shown with the Python SDK's thread helper:

```python
thread = client.beta.messages.thread(
    model="claude-opus-5-6",
    max_tokens=1024,
    cache_control={"type": "ephemeral"},
    system=service_manual,
)
```

Here `service_manual` is the manual's text. Caching starts only once the full conversation, together with `system` and `tools`, reaches the minimum cacheable length.